The usage notes of the initiating-coverage report template, in Anthropic's financial-services repository, set four standards for the content of an equity research initiation report. All data points need citations and sources. The report should always be proofread for accuracy, especially its financial data and calculations. Positive and negative aspects are presented objectively, and specific data and examples take the place of generic statements.